**One status code for two blocked archive operations**

When a federation rule that is still live (not archived) stands in the way of an archive request, the Claude API responds with HTTP 400 instead of archiving. Two operations behave like this: archiving an issuer and archiving a service account. Someone who has seen the rejection during issuer archival can expect it again from the Archive Service Account endpoint, `POST /v1/organizations/service_accounts/{service_account_id}/archive`, whenever a non-archived rule targets the account.